**What adding `secret_store` changes**

The `secret_store` section, added to the settings file of a self-hosted Claude Managed Agents server, redirects where vault credential secrets are written. Without it, the server stores them in its own database. With it, the secret of each new vault credential goes to your secret manager, under a name prefix that you reserve for the server, and the database holds only a reference. If you later remove the section, the server no longer finds the secrets that it wrote there until you restore the old values.